**When a Managed Agents agent won't accept an update**

An update to a Claude Managed Agents (beta) agent can be turned away because of a custom tool that was already on the agent. The fix is to include a `tools` list in the update in which the offending name is gone, either because the tool was renamed or because it was dropped. An update that omits `tools` doesn't meet the condition. The names that cause this behavior are those beginning with `ant__`, a prefix that new custom tools can't use.